On the wire, a state handle such as `basket_id` is an ordinary string, since the Model Context Protocol (MCP) defines no schema or format for handles. With no handle concept in place, the protocol cannot enforce how handles are generated, how long they last or whether they are checked against the caller's auth context. For that reason the handle security advice in SEP-2567, created on 2026-03-11, has the standing of guidance rather than a protocol requirement.